The feature-risk-assessment skill in Anthropic's `product-legal` plugin (repository `claude-for-legal`) sets itself apart from the plugin's launch review in two short sentences: "The launch review is broad. This is deep." It also states that most launches do not need it. By its own estimate it serves the 10% of cases where "PIA done, shipped" (a PIA being a privacy impact assessment) is not the right level of scrutiny. Its examples are a novel AI feature, a children's product, and something a regulator is actively looking at.